Connecting Claude to a team's systems, recording baselines and building evals (evaluations) out of the team's real work are the steps that lift an investment firm from the second level of AI maturity to the third. A firm at that second level has already captured its team's expertise in skills and plugins that every member runs. In Anthropic's guide "The AI Investment Firm", the AI maturity curve labels this stage "Team workflows".